Which workspaces of an organization does an Anthropic telemetry destination cover? The Anthropic Terraform provider expresses the answer through three nested attributes named `all`, `exclude` and `include`, each of them read-only. The `anthropic_beta_telemetry_destinations` data source returns them for every destination in its `items` list, and the parent attribute that contains the three is `items.workspaces`.